"Can I make the save depend on a last-modified time?" asks an engineer at a bike-share company. His script reads the repair notes that a fleet agent keeps on Claude Managed Agents, adds a line and writes them back, while the agent may be changing the same file.

A timestamp condition isn't available. For a memory store (the public-beta collection of text files that persists across sessions, header `agent-memory-2026-07-22`), `memories.update` supports exactly one `precondition` type: `content_sha256`. It exists for this cycle of reading, modifying and writing back, so that the write doesn't clobber a concurrent writer. With `mem` as the memory read earlier, the Python call is:

```python
client.beta.memory_stores.memories.update(
    mem.id,
    memory_store_id=store.id,
    content="Dock 12: replace the lock sensor before Friday.",
    precondition={"type": "content_sha256", "content_sha256": mem.content_sha256},
)
```

A mismatch produces `409` (`memory_precondition_failed_error`), which means re-read and retry.